**An extra wait after a schema change**

A Claude API request can be slower when it is the first to use a particular schema, or when that schema has gone unused long enough to leave the cache. Code that builds a different schema for each request invites this delay again and again, whereas fixed schemas and an unchanging set of tools let the cached version be reused. The delay is the schema compilation step of structured outputs.